`1h` (hourly) and `1m` (per-minute) are the fine-grained values of `time_bucket_width` in the Usage and Cost Analytics API. For a report grouped by project or project tag, a beta feature under `analytics-usage-cost-2026-08-24`, they work only if `group_by[]` holds no other dimension such as `model`.

| Width | Longest range | Project tags in `group_by[]` |
| --- | --- | --- |
| `1h` | 3 days | Up to 1 |
| `1m` | 6 hours | Up to 1 |

Because the request sets `time_bucket_width`, it must also send `ending_at`, the end of the range.